**How would I write "every Monday at 9 AM Pacific" for a scheduled Claude agent? Do I convert to UTC first?**

No conversion is needed. A Claude Managed Agents scheduled deployment (beta, `managed-agents-2026-04-01`) takes a standard POSIX cron expression with five fields, `minute hour day-of-month month day-of-week`, plus an IANA timezone identifier:

```json
{
  "schedule": {
    "type": "cron",
    "expression": "0 9 * * 1",
    "timezone": "America/Los_Angeles"
  }
}
```

The expression is matched against literal wall-clock time in that zone. For example, `"0 20 * * *"` in `America/New_York` fires at 8:00 PM local under both EST and EDT. One exception concerns daylight saving days: local times that don't exist are skipped and repeated times fire twice, so stay outside 1-3 AM local or use UTC when that matters.